Applicants to Priya's after-school reading program keep asking the same things: how many hours, what training, what exactly would I do? Her current role sheets are a few outdated lines each, so she answers by phone every time.

Claude can write role descriptions that settle those questions. In Claude Academy's volunteer management example, Claude produces one document covering four positions: Reading Tutors, Reading Buddies, Event Coordinators and Administrative Volunteers. Every role gets the same six parts, namely purpose, key responsibilities, time commitment, qualifications, training requirements and benefits. The wording is specific enough to set clear expectations while staying welcoming to diverse applicants. Priya would list her positions for Claude with a short note on each, as the example prompt does with "work one-on-one with students weekly" for Reading Tutors and "lead small group reading circles" for Reading Buddies.